A freelance financial planner is cautious about installing software from people he has never heard of. Before adding a portfolio toolkit to Claude, he wants to know whether anyone has checked who made it.

The Claude marketplace shows a developer tier on the plugin's page, and for Pyvar Portfolio Analytics that tier is "Verified". The marketplace explains the label this way: "Verified plugins come from developers whose identity Anthropic has verified." The statement concerns the developer's identity, which is the question the planner asked: Anthropic has verified who the developer of this plugin is. He can find the label under "Developer tier" on the listing, next to the categories Finance and Finances, and a "Learn more" link beside the explanation.